An email draft written by Claude can fail to open in Outlook, and the Claude for M365 add-in may count part of it as exceeding Outlook's limits. Four items can be named: the draft's HTML, its subject, its recipient count, or a single recipient's name or address. Anthropic can receive this as a fixed-value label, which is kept off usage events and traces. It rides on the metric that counts the user's press of Open, in the case where Outlook doesn't open the draft.